Trial and error is how a developer at a podcast-transcript startup has been granting rights to teammates, keeping a private spreadsheet of which grants seemed to work and which log each Claude call showed up in.

The startup uses Claude Models on Google Cloud (Anthropic managed), the Claude API run by Anthropic and reached through a Google Cloud project, where access is granted with IAM roles on the project instead of API keys. One reference replaces the spreadsheet: the IAM permissions page at https://platform.claude.com/docs/en/api/claude-models-on-google-cloud-anthropic-managed-iam-permissions. It brings together the permissions, the roles, and the audit log types by route. Log type matters because Data Access logs, which cover most routes, are off by default, while Admin Activity logs are always on. Some organization-level routes recorded in Admin Activity logs aren't listed on that page.